**Working with JupiterOne detection rules from Claude**

Creating and evaluating detection rules from Claude is supported by eight tools. Two are named for writing rules: `create-inline-question-rule` and `update-inline-question-rule`. Two are named for looking rules up: `list-rules` and `get-rule-details`. The other four concern evaluation: `evaluate-rule`, `list-rule-evaluations`, `get-rule-evaluation-details` and `get-rule-evaluation-query-results`. The whole set comes with the JupiterOne connector in the Claude marketplace.